A game programmer new to Zoom sees complaints that point inside the vendor's own header files, about names the compiler does not recognize. He has not edited those files and wants to know where to look.

For Zoom Windows SDK builds, the Zoom plugin's build-errors guide in Anthropic's knowledge-work-plugins repository maps two such messages to includes. "identifier 'X' is undefined" points to a missing include for the header that defines `X`, or to a wrong include order in which an SDK header comes before `<cstdint>`. "unknown override specifier" means a type used in the method signature is undefined, usually because of a missing include or wrong order. An example is `'GetAudioJoinType': unknown override specifier`, which can arise when `AudioType` is undefined and is fixed by this order:

```cpp
#include <meeting_service_components/meeting_audio_interface.h>      // FIRST
#include <meeting_service_components/meeting_participants_ctrl_interface.h>  // SECOND
```